An engineer at a furniture manufacturer, Rafael, maintains an in-house inventory service that no outside vendor supports. Colleagues export spreadsheets from it and paste them into Claude, and he wants Claude to reach the service directly.

For proprietary tools and services like this one, the fitting route is to build a custom remote MCP server. Such a server is hosted on the internet and exposes tools, prompts, and resources that Claude can use; it can integrate with any API-enabled service. Unlike a local MCP server, it needs no installation and configuration on each colleague's device, because any MCP client with an internet connection can reach it. Once Rafael's server is running, he gives colleagues its complete https:// URL. They add it in Claude as a Custom Connector through Settings, "Connectors", "Add", and "Add custom connector", then follow any authentication prompts.